"If we reroute sign-in, will our cataloguers get sent to some unfamiliar address?" asks the lead of an auction house's lot-research assistant. The authorization server accepts only allowlisted IP addresses, and the team plans to move part of its traffic onto a private path.

The browser step doesn't move. In the split-endpoint OAuth setup for MCP tunnels on Claude Platform, currently a research preview, requests are divided by who makes them:

- The user's browser requests `/authorize` on your existing public hostname, which the allowlist already includes.
- Anthropic's back end reaches `/token`, `/register` and the discovery documents through the tunnel.

The authorization server's `/.well-known/oauth-authorization-server` response expresses the split: `authorization_endpoint` names the allowlisted host, and everything else points at `https://auth.<tunnel-domain>`. This arrangement suits teams that would rather not allowlist Anthropic's egress ranges.